An accounting tool gets a notification each time its Claude Managed Agents session goes quiet, but it cannot tell whether the agent wants an expense approved or has hit its spending limit. The developer fetched the session and searched for a reason field without success.

The `session.status_idled` webhook does not explain itself. Its payload is thin, carrying only the event type and resource IDs, and the session object has no `stop_reason` field. The reason lives in the session's events. Take `data.session_id` from the webhook, list that session's events, find the latest `session.status_idle` event and read its `stop_reason`. A value of `budget_reached`, for example, means the session paused at its budget.

The two names differ slightly. `session.status_idled` is the webhook `data.type`, while `session.status_idle` is the session event type, which belongs to a separate namespace.